Claude for commerce's shopping agent, the customer-facing agent in the open-source blueprint, turns a described need into a shortlist and a recommendation. It can also plan a coordinated set of items for a trip, an event, or a room and fit the set to a budget. Products, comparisons, plans, order status, and the cart appear as UI components rendered in the conversation. Whatever a customer asks the agent to remember is applied in later sessions.